**The four primitives of managed agents**

Managed agents on Claude Platform, which are agent loops run on Anthropic's infrastructure, are built from four primitives used in order:

1. **Agent**: the persona, made of a model, a system prompt and a toolset. It is reusable across many runs.
2. **Environment**: where the agent runs, cloud or self-hosted, along with networking configuration.
3. **Session**: a single run of an agent inside an environment, and the unit of work.
4. **Events**: the messages flowing in and out, such as the agent's actions, tool calls, results and replies.